Owen exposes two functions from a veterinary clinic's booking system to Claude. One returns a bare list of appointments and the other a single pet record, both as JSON text, and nothing in his tool definitions says which is which.

The Claude Cookbook tutorial on Programmatic Tool Calling (November 24, 2025, Python, `claude-sonnet-4-6`) puts that information in a "RETURN FORMAT" section of each tool's `description`. The section states whether the JSON string holds an array, not wrapped in an outer object, or a single object. It says to parse the result with `json.loads()` and gives a sample. The `get_custom_budget` description reads:

```
RETURN FORMAT: Returns a JSON string containing a SINGLE OBJECT (not an array). Parse with json.loads() to get a dict. Example: {"user_id": "ENG001", "has_custom_budget": false, "travel_budget": 5000, "reason": "Standard", "currency": "USD"}
```

Owen can write one such section per function.